**Setting `CLAUDE_CODE_OAUTH_TOKEN`**

`CLAUDE_CODE_OAUTH_TOKEN` is the environment variable that gives Claude Code the one-year OAuth token produced by `claude setup-token`. The syntax for setting it differs by shell; replace `your-token` with the value printed in your terminal.

macOS, Linux, WSL:

```bash
export CLAUDE_CODE_OAUTH_TOKEN=your-token
```

Windows PowerShell:

```powershell
$env:CLAUDE_CODE_OAUTH_TOKEN = "your-token"
```

Windows CMD:

```batch
set CLAUDE_CODE_OAUTH_TOKEN=your-token
```

Bare mode (`--bare`) does not read this variable.